**I'm putting together a presentation on clean tech and browsing the themes in Anthropic's theme-factory skill. What kinds of topics is Arctic Frost intended for, and would mine fit?**

Clean tech is one of the five uses that the theme-factory skill names for Arctic Frost, so your topic fits. Under "Best Used For", the file `skills/theme-factory/themes/arctic-frost.md` in the anthropics/skills GitHub repository lists healthcare presentations, technology solutions, winter sports, clean tech, and pharmaceutical content. Although the theme is winter-inspired, only winter sports has a seasonal subject; the other four concern health and technology. The same file describes Arctic Frost as conveying clarity, precision, and professionalism.